**Can Claude track down a flipbook in my Flipsnack account if all I remember is a word from it or the folder it's in?**

The Flipsnack connector for Claude can list and search your flipbook collections in three ways: by status, by folder or by keyword. A remembered folder or a keyword therefore gives it something to search on. Once the right collection turns up, the connector can open its full details, and those details include the collection's direct link. The search covers only the Flipsnack account you signed in with, since every call the connector makes is limited to that account.